What began as "make the trivia-night question generator faster" is turning into a bigger job, and the developer suspects that some of the remaining work on this Claude API app isn't really about timing at all.

The claude-api skill's `latency-optimize` workflow doesn't have to absorb everything itself. It can pass work to four other workflows in the skill: `build-eval`, `prompt-audit`, `hillclimb` and `preserved-thinking-migration`. Its guide says when each handover is appropriate, starting from what the user asked for.

Agreeing to a handover has a limited scope. A yes to a sibling workflow only starts it, and that workflow's sign-offs and billed runs still need separate approval. Until the project has an eval showing that quality held, the latency workflow treats its changes as proposals and labels its timings "quality not checked".